`auto` is a Claude Code permission mode in which a classifier reviews most actions instead of you. A permission mode sets the approval baseline for a whole session. To use `auto` in a non-interactive `claude -p` run, pass `--permission-mode auto`. The classifier's review covers most actions, not all of them.

```bash
claude -p "Run the test suite and fix any failures" --permission-mode auto
```